**`sshHostAllowlist` and SSH links**

`sshHostAllowlist` is a key in Claude Code's managed settings that limits Claude Desktop's SSH sessions to approved hosts. It also holds for SSH links, the `claude://code/new` links with an `ssh_host` parameter that Claude Desktop v2.110.0 or later can open. Desktop checks the allowlist when it connects, so a link doesn't bypass the key, whichever host the link names.